**Q: My company's MCP server just wants an API key on each call, no OAuth. How do I give Claude that key?**

Add the key as a request header on the custom connector, which is a remote MCP (Model Context Protocol) server you connect to Claude by URL. A request header holds a fixed credential that Claude stores and sends on every request to your server. If the **Add custom connector** dialog shows **Request headers**, open it, pick a header name, and type the value exactly as your server expects to receive it. Decide whether the header is **Required** or optional, repeat for any other headers, and click **Add**. On a Team or Enterprise plan, everyone in the organization uses that one credential, so choose OAuth instead if each person needs their own account.